**Where client details go when reading an MCP resource**

Consider a client called ExampleClient, version 1.0.0, that speaks Model Context Protocol (MCP) version 2026-07-28 and wants the file `file:///project/src/main.rs`. It states its protocol version, its identity and an empty capabilities object under three keys prefixed `io.modelcontextprotocol/`, all placed inside `params._meta`. The file address sits beside `_meta` as `uri`. The method it calls is `resources/read`:

```json
{"jsonrpc": "2.0", "id": "read-resource-example", "method": "resources/read", "params": {"_meta": {"io.modelcontextprotocol/protocolVersion": "2026-07-28", "io.modelcontextprotocol/clientInfo": {"name": "ExampleClient", "version": "1.0.0"}, "io.modelcontextprotocol/clientCapabilities": {}}, "uri": "file:///project/src/main.rs"}}
```